A fresh deployment of SPIRE Server and SPIRE Agent is not enough for discovery-mode federation with the Claude API. In that mode of Workload Identity Federation, Anthropic fetches an OIDC discovery document from a publicly reachable HTTPS endpoint, and the component that serves it is left out of the default installation. The missing piece is the SPIRE OIDC Discovery Provider, deployed as a separate service next to SPIRE Server.